Why would a Go app's OpenTelemetry trace lack its Claude API spans when calls go through the Anthropic SDK? One cause to check is whether the requests carry a `traceparent` header. The SDK sends no such header unless a propagator, the component that writes trace context into headers, has been registered, and OpenTelemetry for Go does not register one by default. API spans cannot attach to the trace in that state. Adding the missing registration through `otel.SetTextMapPropagator` fixes this cause:

```go
otel.SetTextMapPropagator(propagation.TraceContext{})
```